The example usage for `anthropic_beta_bedrock_memory` in the Anthropic Terraform provider's documentation sets the three required arguments. Its `memory_store_id` is a reference to the `id` of an `anthropic_beta_bedrock_memory_store` resource, which ties the memory (a text document at a path) to its memory store. The `content` and `path` values are samples.

```terraform
resource "anthropic_beta_bedrock_memory" "example_beta_bedrock_memory" {
  memory_store_id = anthropic_beta_bedrock_memory_store.example_beta_bedrock_memory_store.id
  content         = "Prefers short answers, with dates in ISO 8601 format."
  path            = "/preferences/formatting.md"
}
```